**Would switching providers move a beta to GA?**

For three Claude features the answer is no, because every platform offers them at the same beta level. Whether the code calls Microsoft Foundry, Vertex AI, Amazon Bedrock, Claude Platform on AWS or the Claude API, it gets context editing, compaction and the OpenTelemetry spans that the SDKs emit in the application as betas. A switch to Bedrock can even narrow things: with Claude Mythos 5.2 or Claude Fable 5.2, keep-tail, background and on-demand compaction are not listed there, so a design should not depend on them.